The **Add key** dialog collects the details of a customer-managed encryption key (CMEK) in much the same way on Claude Platform and Claude Enterprise. It first asks for a **Display name** and a provider, where you select **AWS KMS**. After **Continue**, you paste the key's ARN into **KMS key ARN** and click **Add**. Claude Enterprise also has you tick a checkbox before **Continue** confirming that you have read the CMEK documentation, and on that product adding the key can't be undone.